Revocation is how a developer stops a compromised or retired iOS or macOS app that calls the Claude API through App Attest. It acts on the app integration, the app's registration in the Claude Console: outstanding tokens are revoked, and devices can no longer request new ones. The step is permanent. Restoring access takes a new app integration and an update to the app so that it uses the new client ID.